# Smoke tests to keep beside a Claude Code migration in a PHP and Ruby repository

One repository holds a PHP storefront and a set of Ruby maintenance scripts. Both call Claude in Amazon Bedrock, the Messages API on the `bedrock-mantle` endpoint. When the team moves to a newer Opus model, it follows three steps.

**1. Upgrade the tool.** Claude in Amazon Bedrock should be used with the latest Claude Code version, so begin in a terminal:

```bash
claude update
```

**2. Request the migration.** Inside Claude Code, enter the line that has it move the project's code to a newer model:

```text
/claude-api migrate this project to the latest Claude Opus model
```

**3. Send one request per language.** Set the model ID in each test to the one the project now uses. The tests below show Claude Opus 5.5.

PHP builds a `MantleClient` with `awsRegion`, limits output with `maxTokens` and lets `array_find` return the first block whose `type` is `'text'`:

```php
use Anthropic\Bedrock\MantleClient;

$client = new MantleClient(awsRegion: 'us-east-1');

$message = $client->messages->create(
    model: 'anthropic.claude-opus-5-5',
    maxTokens: 1024,
    messages: [
        ['role' => 'user', 'content' => 'Reply with a short greeting.'],
    ],
);

echo array_find($message->content, fn ($block) => $block->type === 'text')->text;
```

Ruby spells the same settings `aws_region` and `max_tokens`, and it selects the reply by class with `grep(Anthropic::Models::TextBlock)`:

```ruby
require "anthropic"

client = Anthropic::BedrockMantleClient.new(aws_region: "us-east-1")

message = client.messages.create(
  model: "anthropic.claude-opus-5-5",
  max_tokens: 1024,
  messages: [{role: "user", content: "Reply with a short greeting."}]
)

text_block = message.content.grep(Anthropic::Models::TextBlock).first
puts text_block.text if text_block
```

The Ruby test prints nothing when the reply has no text block, so treat empty output as a failed check.